A 402-line inventory agent is the starting point for a hands-on exercise at Code w/ Claude 2026. Those who take part inherit the agent, break it apart live on Claude Managed Agents, and follow each change with a run of evals, or evaluations, "to see what flips", in the words of the session description. The description says that this is how participants learn the framework for choosing among a tool, a skill, and a subagent. The exercise belongs to the session called "Tool, skill, or subagent? Decomposing an agent that outgrew its prompt".